**A confirm button that can't be guaranteed**

The developer of a market-research dashboard wants analysts to see a plan and click Confirm before the agent fans out over hundreds of sources. He assumed the platform would pause and wait.

It doesn't. In Claude Managed Agents (beta), a workflow run is the background execution of a multi-agent program that the agent writes under dynamic workflows (`multiagent_20261001` type, not on Amazon Bedrock). No approval step precedes a run, and permission policies cover the tools that a run's agents call, not the start of the run.

What he can do is ask in the prompt:

```text
Before you start a run, describe its phases and how many agents each one runs. Then wait for my go-ahead.
```

Nothing enforces that request. To cap spend, runs included, he can set a session budget when creating the session; an existing session can't gain one.